**The workspace pin: syntax and ID lookup**

The workspace pin is the `workspace_id` argument of the Anthropic Terraform provider. On the Claude API it can be left out, unlike the required `organization_id` that it accompanies. When present, it makes the provider check the workspace in addition to the organization.

```hcl
provider "anthropic" {
  organization_id = "00000000-0000-0000-0000-000000000000"
  workspace_id    = "wrkspc_00000000000000000000000"
}
```

Workspace IDs are listed in the Claude Console under Workspaces, at https://platform.claude.com/settings/workspaces.